The nCino MCP, which connects Claude to an nCino environment, can change configuration as well as read it: it can change feature flags or system properties. Two conditions apply. Configuration changes are limited to registered sandbox orgs, and the tool that runs those changes is annotated as destructive, which allows the AI client to require approval before a change goes ahead.